**Q: Code review flagged my Claude tool loop as "fragile": it looks up handlers by `name` and runs calls concurrently. It passes all tests. What's the risk?**

The reviewer has two valid points if you use the client toolsets `computer_toolset_20260801` or `browser_toolset_20260801` on the Messages API.

First, member names aren't unique. The two toolsets overlap on names such as `screenshot`, and one of your custom tools might match a member's name too. Member `tool_use` blocks carry `toolset_name` (`computer` or `browser`), so key your handlers on the pair of `toolset_name` and `name`.

Second, when Claude issues several member calls in a single turn, they make up a batch action. Your application has to run them in order, so concurrent execution is wrong for those calls.